**Q: Auditing a polyglot monorepo. Current Anthropic SDK and CLI versions? Machine-readable if possible.**

The latest versions of Anthropic's tools are `2.24.0` for the `ant` CLI, `2.25.0` for both the Python and Ruby SDKs, `1.25.0` for both the TypeScript and PHP SDKs, `13.25.0` for C#, `2.27.0` for Go, `3.27.0` for Java, and `0.5.0` for the Rust SDK, which is in beta. The numbers differ from one language to the next, so compare each dependency against its own entry. For a machine-readable copy, Anthropic publishes the same versions as JSON at this URL:

```
https://platform.claude.com/docs/sdk-versions.json
```

If the audit leads to upgrades, note that each major version of a client SDK sends one API version by default.